How much of this session's input came from the prompt cache? A Claude Code status line script can show the answer as a fraction from 0 to 1, such as 0.91: cache reads divided by the sum of cache reads, cache writes, and uncached input for the main conversation. Claude Code v2.1.251 or later supplies it as `prompt_cache.hit_ratio`, and the script must allow for `null` while all three counts remain zero.